A translator who uses Claude for drafting remembered that Anthropic's Privacy Policy once had a numbered section just for residents of Brazil, where she lives. Her old note said "Section 12", and she wanted to know where region-specific text sits now.

The place to look is Section 11 of Anthropic's Privacy Policy. Effective January 12, 2026, Anthropic consolidated its regional supplemental disclosures under Section 11. Regional supplemental disclosures are the extra statements addressed to residents of particular places, such as the Supplemental Disclosures for Residents of Brazil that were Section 12 in the December 17, 2024 version. Anthropic described the consolidation as one of two minor updates made on that date; the other added a link to the Consumer Health Data Privacy Policy.